Writing a JSON schema by hand is optional for developers who want schema-following answers from Claude. A type in the programming language can describe the structure, such as a Zod schema in TypeScript. The SDK helpers for JSON outputs, part of structured outputs on Claude Platform, fill `output_config.format` and return the response parsed into that type. Here the TypeScript SDK's `zodOutputFormat()` prepares the value for `client.messages.parse()`.

```typescript
import { z } from "zod";
import { zodOutputFormat } from "@anthropic-ai/sdk/helpers/zod";

const ContactInfoSchema = z.object({
  name: z.string(),
  email: z.string()
});

// Inside the client.messages.parse() arguments:
// output_config: { format: zodOutputFormat(ContactInfoSchema) }
```